**Our CI runs Claude Code with the company's Console API key. It's the same company, so shouldn't the policy from claude.ai Admin Settings apply?**

It doesn't. Claude Code picks up the managed settings of whichever organization owns the credential the session authenticates with. An API key made in the Claude Console (platform.claude.com) is owned by the Console organization where it was created, and that organization is distinct from your claude.ai Team or Enterprise organization, even within one company.

As a result, the server-managed settings you configured in claude.ai Admin Settings never arrive in that CI job, or in any other session authenticating with the Console key. Reaching the job takes either an OAuth token authorized for your Team or Enterprise organization or a managed settings file deployed to the machine.